The pre-hillclimb audit is a rerun of the eval health checklist just before round 1 of a hillclimb, the round-by-round improvement of a Claude API application against an eval's scores. The checklist is also rerun before the first full paid pass. Climbing on a broken eval multiplies its misdirection: the thing that "improves" is an artifact, and nothing ships. An hour of auditing up front routinely saves days of chasing phantom differences.